Three endpoints fall under the data handling rules for Claude Managed Agents self-hosted sandboxes (beta):

```text
/v1/agents
/v1/sessions
/v1/environments
```

Two rules apply to each of them. The first is that they are not eligible for zero data retention (ZDR), except for self-hosted Managed Agents under Legacy ZDR; session transcripts persist until you delete them. The second is that they are not eligible for HIPAA, a status shared by all Managed Agents sub-features.